**Q: If I quit Claude Code and come back to the session later, are my scheduled tasks gone? Separately, can I reload plugins from my phone?**

Claude Code 2.1.110 (April 15, 2026) covered both cases. It changed `--resume` and `--continue` so that reopening a session with either flag brought its scheduled tasks back. The condition is that the tasks are unexpired.

For your phone, the release made three more commands work from Remote Control clients, which are the mobile and web clients: `/context`, `/exit`, and `/reload-plugins`. The last of these is the one you need for reloading plugins.